An extra key is needed one level down in the requests that a chess-coaching app sends to Claude. Its Java developer has so far added unlisted values only on the outer request builder, and this one belongs inside the metadata object.

In the Anthropic Java SDK, a nested class takes undocumented properties through its own builder. For `com.anthropic.models.messages.Metadata`, call `putAdditionalProperty()` with a name and a `JsonValue` (a raw JSON value), then read it back from the built nested object using `_additionalProperties()`:

```java
import com.anthropic.core.JsonValue;
import com.anthropic.models.messages.MessageCreateParams;
import com.anthropic.models.messages.Metadata;
import com.anthropic.models.messages.Model;

Metadata metadata = Metadata.builder()
    .putAdditionalProperty("secretProperty", JsonValue.from("42"))
    .build();

MessageCreateParams params = MessageCreateParams.builder()
    .maxTokens(1024L)
    .addUserMessage("Explain the Sicilian Defense")
    .model(Model.CLAUDE_OPUS_5_6)
    .metadata(metadata)
    .build();

System.out.println(metadata._additionalProperties());
```

The security warning for `putAdditional` methods applies here too: give `putAdditionalProperty()` trusted input data only.